**Q: When I fetch a project tag key with the Claude Admin API, do I put the tag's name in the URL?**

The URL takes the tag key's ID. Get Project Tag Key has a single path parameter, `project_tag_key_id`, a string, and tag key IDs are prefixed `tkey_`. It fills the last segment of the path:

```
GET /v1/organizations/apps/project_tag_keys/{project_tag_key_id}
```

If the value you're inserting doesn't begin with `tkey_`, it isn't a tag key ID. Along with the ID, send `anthropic-beta: ce-project-tags-2026-10-09` and an organization-level Admin API key with the `read:project_tags` scope. The Admin API for project tags is in beta for eligible Claude Enterprise organizations.